For weeks, Tom has been posting chat reminders asking forty developers to pick the older Opus by hand. He administers Claude Code on Amazon Bedrock, and his company is holding at Claude Opus 5.5 while it waits for its account team to confirm zero data retention.

Pinning replaces the reminders by tying the `opus` alias to one exact model ID. Tom sets the `ANTHROPIC_DEFAULT_OPUS_MODEL` variable in managed settings, inside the `env` block:

```json
{
  "env": {
    "ANTHROPIC_DEFAULT_OPUS_MODEL": "us.anthropic.claude-opus-5-5"
  }
}
```

The `us.` part is a cross-region inference profile prefix. On Mantle it is left off, giving `anthropic.claude-opus-5-5`.

The pin covers half of what zero data retention needs. The company must also stay on Opus 5.5 until the AWS or Anthropic account team confirms the account, and have that team confirm zero data retention for Opus 5.5 and any other model in use.